Collecting the IDs of existing Claude Message Batches into a Java list takes a single statement, with no hand-written paging loop. Each Message Batch is a set of Messages API requests processed asynchronously, and `b.id()` returns its ID. In the Claude Java SDK, the listing comes from `client.messages().batches().list()`, and `.autoPager()` is the step that allows `forEach` to visit the batches.

```java
List<String> ids = new ArrayList<>();
client.messages().batches().list().autoPager().forEach(b -> ids.add(b.id()));
```